`BetaPackagesParams`, an object in the Claude platform's beta Environments API, accepts package versions written in the version semantics of the relevant package manager. For `pip`, a versioned entry looks like the line below. Leaving the version off installs the latest release. Checking that the package and the version actually exist is the caller's responsibility.

```
package==1.0.0
```